**Riding out a brief API overload during a benchmark run**

A short overload partway through a full Messages API benchmark run can cost a question its whole score if the client gives up too soon. Out of the box, the Anthropic Python SDK makes 2 retries. To keep a transient failure from turning into a zero, the Claude Cookbook's agentic search harness allows 20 by setting the `max_retries` argument on the client. Extra retries do not fix server-tool throttling, since those calls return HTTP 200.

```python
import anthropic

client = anthropic.Anthropic(max_retries=20)
```